**If I'm deep into a long Claude Code conversation and change models with `/model`, does the new model reuse the cached context?**

No. In Claude Code, every model keeps its own prompt cache, so what was cached for the model you were using doesn't carry over to the one you switch to. The first request after the switch re-reads the entire conversation uncached.

`/model` is still the right tool for switching mid-session, because Claude Code reads the `model` settings key only at session start and editing it in a file won't affect the open session. Just expect that first request on the new model to process the whole conversation without the cache.